Days of manual compilation once went into turning complex datasets into executive summaries, according to Anthropic, and its financial analysts now automate that routine reporting. Custom prompts pull key metrics out of quarterly results, mark anomalies that need investigating and write narrative explanations of variance analysis. Technical financial concepts are also restated in clear business language for business units. Anthropic's Finance team does all of this with Claude.